**Under what conditions would you move the advisor reminder later than turn 2?**

Two cases justify it. For context, the advisor tool (beta, Claude API) lets an executor model consult a stronger advisor model, and `NUDGE_TURN` is the constant in your own loop, 2 by default, for the assistant turn before which you remind an executor that hasn't consulted yet.

The first case is a workload that mixes simple and complex tasks. Consider 3 there, so tasks that finish in two turns complete before the reminder fires. The second is an executor that already calls the advisor reliably, typically starting at some turn N. Set `NUDGE_TURN` greater than N, so an executor that usually begins at turn 5 gets 6 or higher. You find N by measuring before you add the nudge.